Some events in a Claude Managed Agents (beta) session should finish only their own case, while others should stop the client from reading altogether. TypeScript code separates the two by labeling the iteration. After `const stream = await client.beta.sessions.events.stream(session.id)` opens the stream and `client.beta.sessions.events.send(session.id, { events: [...] })` submits the task, the loop is written as `loop: for await`:

```typescript
loop: for await (const event of stream) {
  switch (event.type) {
    case "workflow_run.created":
      console.log(event.workflow_run_id);
      break; // leaves the switch only
    case "session.status_terminated":
      break loop; // leaves the loop
  }
}
```